A platform engineer at a retail chain has built internal tools for checking store inventory. They run as servers inside the company's private network, and she wants employees to reach them through Claude while the servers stay where they are.

MCP tunnels address this. MCP stands for Model Context Protocol, and her tools are exposed as MCP servers, which Claude can connect to. MCP tunnels connect Claude to MCP servers inside an organization's private network, which is exactly where hers sit. The Claude changelog announced that MCP tunnels are now generally available on Claude Enterprise. If her company is on Claude Enterprise, she can use MCP tunnels to connect Claude to the inventory servers in the private network.